**Q: Which retention setting goes on the Bedrock project I make for an EFS customer, and what should I save from the output?**

Use the `aws_review` data retention mode. For Enterprise Frontier Safeguards (EFS) on Amazon Bedrock, a platform creates the project with the AWS CLI:

```bash
aws bedrock create-project \
  --name example-co \
  --data-retention mode=aws_review \
  --region us-east-1
```

Keep two values from the response: the project's ID and its ARN. Later onboarding steps need them, including the link between the project and the user profile that identifies the end customer to Anthropic.

The project belongs to that one end customer (the customer to whom you serve Claude) and nobody else. Never reuse the project, or the user profile, for a different end customer.